Rosa wrote a small program that feeds bus timetable data to an AI application on her laptop. Her colleagues now want to use a hosted copy, and she fears that moving it onto the network means redesigning every message it sends.

The Model Context Protocol (MCP) is built to prevent that rewrite. Its transport layer looks after the communication channel and authentication between an MCP client and an MCP server, which covers establishing the connection, framing messages and keeping communication secure. Those details are hidden from the protocol layer, so messages use one JSON-RPC 2.0 format whichever transport carries them.

Rosa's local program can use the stdio transport, and the hosted copy can use Streamable HTTP, which reaches remote servers. The channel and the authentication differ between the two, while her requests and responses keep their format.